**What kinds of Unity projects does the Zoom plugin for Claude suggest building with the Zoom Video SDK?**

Five high-level scenarios appear in the Unity material of the plugin's `video-sdk` skill. The Zoom plugin is a partner-built Claude plugin for planning, building and debugging Zoom integrations, published in Anthropic's `knowledge-work-plugins` repository on GitHub. Its Unity scenarios are:

1. Interactive virtual events
2. Training simulators with a live instructor
3. Support walkthrough spaces
4. Product demo theaters
5. Experimental mixed-reality collaboration

Each scenario gets a brief description of two points. The list is kept in the file `partner-built/zoom-plugin/skills/video-sdk/unity/scenarios/high-level-scenarios.md`.